**Q: I keep seeing "Smart Apps" mentioned in connection with DXC's insurance platform. Am I right that each one handles just one task?**

Yes. At DXC Technology, Smart Apps are purpose-built agents for single insurance jobs. One example is first notice of loss, the step when an accident is reported. Another is reserving, which means setting money aside for a claim. DXC also built a workers' compensation Smart App on Claude for a regulated earnings calculation. Smart Apps form one layer of Assure, DXC's orchestration platform, and Anthropic's customer story says the single-job design lets clients start small, prove value, and scale.